# Worked example: one-time codes in a Claude Desktop SSH remote session

Priya uses Claude Desktop on Windows to run Claude Code on a Linux host over SSH. The host asks for a one-time code at login, and its `sshd_config` sets `MaxSessions 1`, which permits one session per connection. Her device connects with its OpenSSH client.

**How many codes does she enter?** Connecting costs at least two sign-ins, and each terminal tab costs at least one more. The host prompts at each of these, so a connection with two tabs means four prompts or more. A reconnect brings at least two further sign-ins.

**Why does her `!` command fail?** Under `MaxSessions 1`, a session that runs commands starting with `!` needs at least one extra sign-in, and on a host that wants a one-time code those commands fail. She runs them in a terminal tab.

**Why are her attachments missing from the SFTP log?** With Claude Desktop 4.23118.0 or later, a Windows device using its OpenSSH client can transfer files without the host's SFTP service when the login asks for a one-time code or a PIN. The app's built-in SSH client would use SFTP, but it supports less of her SSH configuration and can't connect under `MaxSessions 1`.

**What about her colleague on a Mac?** His app says that previews and attachments are off and that the host "refused the second sign-in". The file transfer sign-in was rejected, which can happen when the same code is entered twice. If it recurs each time, he should use a method with no prompt, such as a key held by the SSH agent. When his Mac detects the session limit, the server logs `no more sessions`, a line that can repeat and needs no response.